Every modelling operation in a CAD plugin, from extrude to chamfer, is exposed to Claude as its own tool, and there are hundreds. A typical session touches a handful. The plugin's author notices that less room is left for drawings and conversation than expected, and considers shipping separate builds with hand-picked tool lists.

The cause is that tool definitions occupy the context window themselves. Everything in a Claude API request counts toward it: the system prompt, every message in `messages`, and the tool definitions, which are part of the input on every turn.

The tool search tool reduces this cost by deferring tool definitions. Prompt caching is no substitute, since it changes what cached tokens cost, not whether they count: `input_tokens`, `cache_read_input_tokens` and `cache_creation_input_tokens` all count toward the window. The author can estimate a request's size before sending it with the token counting API.